**Why does validation reject my Claude Code mod when I hand `$` to a helper?**

*My hook defines a small helper inside itself and calls `helper($)`. `claude plugin validate` fails. Where am I allowed to pass `$`?*

The helper's location is the problem. In a Claude Code mod, `$` is the mods API that a hook receives, and passing it to a function defined inside the hook fails validation. Passing it to a method fails too. Move the helper to the top level of the file that holds the hook, and the call is accepted. A hook may also give `$` to the `read` and `update` functions that `$.state` uses. From Claude Code v2.1.299, a function imported from another of the mod's files also works if it is declared there with the `function` keyword.